**The Helper, Delegate and Subscription Pattern in the Zoom Video SDK**

Anthropic's knowledge-work-plugins repository on GitHub includes, under partner-built/zoom-plugin, a Claude plugin for planning, building and debugging Zoom integrations. Among its Video SDK materials for Linux is a guide to the SDK's architecture, which claims that one three-step pattern is enough to implement any Zoom Video SDK feature. The steps are to get the singleton or helper, implement the delegate, and then subscribe and use.

The guide applies this pattern to ten areas: video subscription, audio processing, screen sharing, raw data capture, raw data injection through virtual devices, recording, live streaming, transcription, commands and chat.

The first step depends on a singleton hierarchy. A C++ program obtains one main SDK object, and each helper, which is an object dedicated to a particular feature, is retrieved from it:

```cpp
IZoomVideoSDK* video_sdk_obj = CreateZoomVideoSDKObj();

IZoomVideoSDKAudioHelper* audio = video_sdk_obj->getAudioHelper();
IZoomVideoSDKVideoHelper* video = video_sdk_obj->getVideoHelper();
IZoomVideoSDKShareHelper* share = video_sdk_obj->getShareHelper();
IZoomVideoSDKChatHelper* chat = video_sdk_obj->getChatHelper();
IZoomVideoSDKRecordingHelper* rec = video_sdk_obj->getRecordingHelper();
IZoomVideoSDKLiveStreamHelper* stream = video_sdk_obj->getLiveStreamHelper();
IZoomVideoSDKLiveTranscriptionHelper* transcription = video_sdk_obj->getLiveTranscriptionHelper();
```

Each of these seven getters returns a pointer whose type is named after its feature, covering audio, video, sharing, chat, recording, live streaming and live transcription.

Helpers have a defined scope, which the guide marks as its key insight: "Helpers control YOUR streams/actions." They act on what the application itself sends or does. Data produced by other participants reaches the application by a separate route, in which the application subscribes to those participants' pipes or canvas. The second step, the delegate, is a class that implements the SDK's callback interfaces so that it can receive events.